Ben coaches runners and built an agent that analyzes training results. The output is text, yet the numbers would be easier to read as charts, and he would like a simpler way to start a run.

One upgrade that the `wrap-up` skill in anthropics/launch-your-agent may suggest is a "generated interface": a page or small app that Claude Code builds in a follow-up session. The skill raises it only when it suits how the founder will actually use their Claude Managed Agent, and shapes it to the need. It names three forms. One is graphical output for results that want charts. Another is a results viewer that pulls outputs and verdicts via the Files/Sessions API. The third is a simple way to interact with the agent: kick off a run, steer it, and answer its confirmations. The wrap-up pitches the idea, and the building happens later.